**Migration note: moving a cached search tool from the Ruby SDK to the Go SDK**

A team rewriting its Claude API service from Ruby to Go has to relocate one field. Both SDKs offer the tool runner, a beta helper that runs tools when Claude calls them and manages the conversation. The field is `cache_control`, the marker that enables prompt caching on a tool result.

The Ruby runner offers no hook that hands back tool results, so the old service edited them in place. After `runner.next_message` returns, the results the runner added sit at the end of `runner.params[:messages]`, and they can be changed there until the next request sends them to Claude.

```ruby
loop do
  message = runner.next_message
  break unless message

  last = runner.params[:messages].last
  if last && last[:role] == :user && last[:content].is_a?(Array)
    last[:content].each do |block|
      block[:cache_control] = {type: "ephemeral"} if block[:type] == :tool_result
    end
  end

  break if message.stop_reason != :tool_use
end
```

This code marks the outer `tool_result` block, which the Go runner does not let you touch. In Go the marker moves into the tool's handler, onto the text block that the handler returns:

```go
searchDocuments, err := toolrunner.NewBetaToolFromJSONSchema(
	"search_documents",
	"Search documents for relevant information.",
	func(ctx context.Context, input SearchDocumentsInput) (anthropic.BetaToolResultBlockParamContentUnion, error) {
		return anthropic.BetaToolResultBlockParamContentUnion{
			OfText: &anthropic.BetaTextBlockParam{
				Text:         fmt.Sprintf("Found 3 documents matching: %s", input.Query),
				CacheControl: anthropic.NewBetaCacheControlEphemeralParam(),
			},
		}, nil
	},
)
if err != nil {
	log.Fatal(err)
}
```

`toolrunner.NewBetaToolFromJSONSchema` takes a name, a description and a handler, and it returns both the tool and an error. The handler receives a typed input, here the team's own `SearchDocumentsInput` type with a `Query` field.

The same split runs across other SDKs. Java behaves like Go and accepts the marker only on inner content blocks. PHP ends up where Ruby does, on the `tool_result` block itself, though it gets there by pushing a result built by hand.